**Version 90+ for virtual background in the Zoom Video SDK**

Version 90 or later is the threshold for virtual background in one of the browsers covered by the Zoom plugin's Video SDK web troubleshooting guide, and users on an older release are told to update. The guide also notes some WebRTC (browser real-time media) issues in that browser and advises switching to Chrome when it is critical. Both entries belong to Firefox.